Is your copy of the Claude Platform CLI current enough to request an `org:admin` token for a Claude Console organization? It has to be the latest version. If it lags, install the newest one using Homebrew on macOS, `go install` from source, or the curl script on macOS, Linux or Windows Subsystem for Linux. To find out where you stand, look up the top release on the GitHub releases page of `anthropics/anthropic-cli` and match it against the output of `ant --version`.